Changing an existing agent over HTTP in Claude Managed Agents uses the same method as making a new one. Both are `POST` requests, told apart by path: `POST /v1/agents` creates an agent and `POST /v1/agents/{id}` updates it. Retiring one permanently is also a `POST`, sent to `/v1/agents/{id}/archive`. Reading uses `GET`, with `GET /v1/agents` returning the list and `GET /v1/agents/{id}` returning a single agent. Create, update, archive, list and get make up the five agent operations.